Every crash in a QA lead's test-triage tool logs the same unhelpful sentence, whatever went wrong:

```
Command failed with exit code 1 (exit code: 1)
Error output: Check stderr output for details
```

He tried printing the exception's `stderr` attribute and got that same wording again.

His tool runs on the Python Claude Agent SDK, which raises `ProcessError` when the Claude Code process exits with a nonzero code. The `Error output` line is fixed text rather than the process's real error output, and the same fixed text fills the exception's `stderr` attribute. Neither place will show what the process wrote.

To capture what the Claude Code CLI actually wrote to stderr, its standard error stream, he passes a `stderr` callback in `ClaudeAgentOptions` and logs what the callback receives.